Two pages is the limit on how much body text Claude is told to read when titles fail to show what kind of contract it has. The case arises with something like a document called just "Agreement" and no exhibits listed. After those first two pages settle the question, Claude should stop reading and send the agreement to a review skill. This fallback applies only to genuinely ambiguous structures and is set out in `/commercial-legal:review`, from Anthropic's Commercial Counsel plugin.